Per-directory CLAUDE.md files split Claude Code's project instructions across the directories they describe. Claude then loads the repository-wide rules plus only the conventions for the code being worked on. They address a weakness of keeping a single CLAUDE.md at the root of a large codebase. Such a file tends either to grow until it covers every subsystem's conventions, spending context on unrelated instructions, or to stay too generic to be useful.